Research is a Claude feature designed for deep, multi-step research on specific topics. It automatically performs extensive searches of the web and of internal data. Compared with enterprise search, the "Ask Your Org" project on Team and Enterprise plans, Research takes longer and may use more messages. It is best suited to complex research projects.